**Q: How exactly do I compute whether a cached MCP response has expired? When does the clock start?**

It starts when your client receives the response, measured by the client's local time. The Model Context Protocol (MCP) specification, version 2026-07-28, has the client record that moment as `t_received` and consider the response fresh while this holds:

```
now < t_received + ttlMs
```

Here `ttlMs` is the time-to-live in milliseconds that the server attached to the result. With `ttlMs: 300000`, a `tools/list` response needed two minutes after it arrived is still fresh and can come from the cache. Five minutes after arrival the TTL has expired, the response is stale, and the client SHOULD re-fetch it on the next access.